**Q: Which VC++ runtime DLLs does an x64 Zoom Meeting SDK app on Windows ship with?**

The x64 list in the deployment guide of the Zoom plugin, from Anthropic's knowledge-work-plugins repository, includes these Microsoft Visual C++ runtime files:

```
concrt140.dll
msvcp140.dll
msvcp140_1.dll
msvcp140_2.dll
msvcp140_codecvt_ids.dll
vccorlib140.dll
vcruntime140.dll
vcruntime140_1.dll
ucrtbase.dll
```

It also names a set of DLLs beginning with `api-ms-win-core-`, for example `api-ms-win-core-console-l1-1-0.dll` and `api-ms-win-core-synch-l1-2-0.dll`, and a set beginning with `api-ms-win-crt-`, for example `api-ms-win-crt-runtime-l1-1-0.dll` and `api-ms-win-crt-stdio-l1-1-0.dll`. All of them go in the same directory as the SDK DLLs, after the `bin/aomhost` directory has been removed.